What began as one analyst's experiment at a construction materials manufacturer, a tool that drafts replies to quote requests with the Claude API, now serves the whole sales floor. The analyst still pays by credit card and files an expense report, while the finance department would prefer to receive an invoice.

How a customer can pay depends on the kind of account. Standard Claude API accounts can pay with major credit cards, and both credit purchases and payment methods are handled on the Billing page of the Claude Console (`platform.claude.com/spending/billing`). Invoicing and other payment methods are something enterprise customers can arrange.

To discuss enterprise pricing options, the manufacturer can email sales@anthropic.com or contact sales from the Claude Console. Whichever method is used, payments are in USD.